**Q: I assumed the Yardi Matrix plugin in the Claude marketplace was aimed at people hunting for an apartment to rent. Is that who it's for?**

No, the stated audience is different. The Yardi Matrix listing in the Claude marketplace says it is designed for analysts, investors and asset managers "who need reliable real estate data quickly to make informed decisions."

The capabilities that the listing describes fit those three roles. They include benchmarking portfolios against their markets, surfacing distressed assets and acquisition opportunities, pulling rent trends and occupancy metrics, and generating market intelligence reports. Tool names such as `loan_maturity_analysis`, `calculate_risk_scores` and `portfolio_market_comparison` point in the same direction.